# How to carry a CAISey citation into a returned field

CAISey, the assistant of CAIS, cites documents in its answers to the `ask_caisey` tool. In Anthropic's Claude for Financial Advisors plugin, the file `providers/cais/ask-caisey.md` tells Claude how to pass those citations on.

1. **Look for a bracketed number.** A marker such as `[1]` on a sentence or a row points to an entry in the answer's `citations` list. A value taken from a sentence with no number carries no citation.
2. **Find the entry.** It is the one whose `citation_number` equals the bracketed number. It supplies the document (`file_name`), its pages (`page_numbers`) and the `citation_id`.
3. **Use the list from the same answer.** The entry comes from the answer the value came from and never from another answer's list. The file gives the reason: one `citation_id` has pointed at two different pages in two answers.
4. **Write the citation after the value**, with every page the entry lists:

```
[CAIS citation cite_0f3a9b27: Harbor Point Credit Fund - Offering Package.pdf, page 12]
```

5. **Keep the form wherever the citation travels.** A document that carries it may shorten the file name. It never drops CAIS's name, the citation id or the page, because those tell a reader which system to check the value against, and where.
6. **Keep the figure's own qualifiers beside it.** That a total is an estimate, or a value's as-of date, stays with the figure. A line about how the information may be used, such as that it is for the advisor's evaluation or is not advice, is not a field and goes nowhere in what the read returns.